**A finished plugin scan that did not pass, warn or fail**

A plugin version's content scan can finish without reading `pass`, `warn` or `fail`, and the version is still withheld. Try once more by storing a new version of the plugin and reading its scan. Getting the same outcome on the new version, with no edits left to make in the files, is the point at which support should take over. In Plugins API responses, this case appears in `content_scan` as `completed` with `unknown`.